"Impossible, not tedious" is a design test proposed in Anthropic's guide on Zero Trust for AI agents. It is meant for evaluating any security control in the guide, and it consists of a single question: "does this make the attack impossible, or just tedious?" The guide states that this test informs every one of its tier recommendations.